The Super Agent, which Genspark launched in early 2025, is model-agnostic by design: different frontier models do different jobs within it. Anthropic's Genspark customer story describes two central roles for Claude. One is the agent loop itself, in which the model decides the next step of a task. The other is code generation, since Claude writes the code that produces the AI slides, AI spreadsheets and AI documents that users see.